# Worked example: from two agents to a running team session

Two Claude Managed Agents already exist, `standards_researcher` and `lesson_writer`. The task is to put a coordinator over them and start it on a water cycle unit. The code uses the Anthropic Python SDK (`anthropic>=0.118.0` for `initial_events`) with the beta header `managed-agents-2026-04-01`.

What turns an agent into a coordinator is the `multiagent` argument. Its roster of ids is enough: the tools for spawning children and delegating to them are added automatically.

```python
import time

BETAS = ["managed-agents-2026-04-01"]
coordinator = client.beta.agents.create(
    name="unit_planner",
    model={"id": "claude-sonnet-5-5"},
    system="You plan one-week teaching units.",
    tools=[{"type": "agent_toolset_20260401"}],
    multiagent={"type": "coordinator",
                "agents": [standards_researcher.id, lesson_writer.id]},
    betas=BETAS,
)
env = client.beta.environments.create(
    name="curriculum-studio",
    config={"type": "anthropic_cloud", "networking": {"type": "unrestricted"}},
    betas=BETAS,
)
session = client.beta.sessions.create(
    agent=coordinator.id,
    environment_id=env.id,
    title="Unit plan: water cycle, grade 7",
    initial_events=[{
        "type": "user.message",
        "content": [{"type": "text",
                     "text": "Plan a one-week unit on the water cycle for 7th grade science."}],
    }],
    betas=BETAS,
)
```

No follow-up request is needed to post the prompt. Omitting `initial_events` would require a create call and then a separate `user.message`; a non-empty list starts the agent loop right away, and the session heads toward `running`.

One check remains. An organization whose beta header doesn't yet carry `initial_events` gets no error, because the gateway removes the field. Waiting on the status and then looking at the event log exposes this:

```python
deadline = time.monotonic() + 60
while session.status == "idle" and time.monotonic() < deadline:
    time.sleep(1)
    session = client.beta.sessions.retrieve(session.id, betas=BETAS)

if session.status == "idle":
    events = client.beta.sessions.events.list(session.id, limit=1, betas=BETAS)
    if next(iter(events), None) is None:
        raise RuntimeError("initial_events was dropped at the gateway")
```

An idle session with zero events means the seed never arrived. An idle session that does contain the message is still waiting to start.